**Timeline: one custom tool call, from request to result (Managed Agents, Ruby SDK)**

Custom tools in Claude Managed Agents are run by your own application: the session asks for the call, your Ruby code does the work and reports back. Suppose the tool runs a project's test suite.

**1. The request arrives.** The session emits an `agent.custom_tool_use` event. Keep its `id`, which looks like `"sevt_abc123"`.

**2. Permission is read.** Nothing runs until you have looked at the event's `evaluated_permission`. With `deny`, the timeline ends here: the tests are not run and no reply of any kind is sent for the call. With `ask`, the call must be confirmed first, and only afterwards may the tool start.

**3. The tool runs.** Your process executes the suite and collects its output.

**4. The output goes back.** It is wrapped in a `user.custom_tool_result` event:

```ruby
client.beta.sessions.events.send_(
  session.id,
  events: [{
    type: "user.custom_tool_result",
    custom_tool_use_id: "sevt_abc123",
    content: [{type: "text", text: "All 42 tests passed."}]
  }]
)
```

No dedicated method exists in this flow for results. `send_`, spelled with a trailing underscore in Ruby, is the same call that delivers `"user.message"` and `"user.tool_confirmation"` events; the first argument is the session ID and the `type` inside each hash of `events:` says what is being sent.

The field names in step 4 are easy to confuse with those of a confirmation. A result identifies its call through `custom_tool_use_id` and supplies `content`. A `user.tool_confirmation`, which approves or refuses a paused tool-use event, identifies it through `tool_use_id` and supplies `result`. Copying one hash as a template for the other means changing the type, the ID key and the payload key.